**Briefing: geographic controls for Claude, platform by platform**

Claude is offered through several platforms, and each exposes a different set of geographic controls. Two terms matter. `inference_geo` is the Messages API parameter, supported on Claude 4.6 and later models, that selects where inference runs (`"global"` or `"us"`). Workspace geo is the workspace setting for data at rest and endpoint processing.

| Platform | `inference_geo` parameter | How the inference location is controlled |
| --- | --- | --- |
| Claude API (first-party) | Available | Per request or by workspace default |
| Claude Platform on AWS | Available | `inference_geo` |
| Claude Models on Google Cloud (Anthropic managed) | Available | Per request |
| Claude Models on Google Cloud (Google managed) | Not applicable | Endpoint URL or inference profile |
| Amazon Bedrock | Not applicable | Endpoint URL or inference profile |
| Claude in Microsoft Foundry | Not applicable | US Data Zone Standard deployment type, for deployments hosted on Azure, keeps inference in the United States |

The OpenAI SDK compatibility endpoint does not offer the parameter.

Two of the platforms that accept `inference_geo` carry limits. Data residency is stable on Claude Platform on AWS, yet workspace geo cannot be configured there, and Claude Managed Agents sessions on that platform run with workspace geo `"us"`.

The Anthropic-managed Google Cloud offering fixes more. Its workspaces permit every inference geo and use `"global"` when a request names none. Neither setting can be edited, since the Claude Console shows them as read-only, and workspace geo is not configurable. US-only inference on that platform therefore requires `inference_geo: "us"` in every request.